A developer may want one OpenTelemetry trace that runs from a step in their own service down to the Claude API. In such a trace, their span is the parent of the span that the Anthropic SDK creates, and that SDK span is in turn the parent of the API span. Where the call is placed produces this shape: start your own span, then invoke the Anthropic TypeScript SDK within it, which connects the Claude API span to your trace.